**Q: I've maintained Scrapy crawlers for years. If I use Zyte Web Data in Claude Code, I end up with a normal Scrapy project that I can run on my own, correct?**

Correct. The Claude marketplace listing for Zyte Web Data says that the plugin wires everything it generates into standard Scrapy projects that you can run independently. Two steps come before that. The plugin automatically discovers the extractable fields on the target website, meaning the pieces of data that can be pulled from its pages. It also generates web-poet page objects, the code that extracts those fields, together with pytest test suites. The finished project therefore holds both the extraction code and its tests.